`UserPromptSubmit` is a per-turn hook event in Claude Code. It fires when a prompt is submitted, at a point before Claude has processed that prompt. Despite its name, the event is not restricted to prompts a person types: it also fires on turns that Claude Code starts on its own. A hook is a user-defined handler that Claude Code runs automatically when its event fires.